Readable objects in a Google Cloud customer-owned storage bucket for Enterprise Frontier Safeguards (beta) depend on the encryption key that Terraform created. Disabling or destroying that Cloud KMS key or its versions would leave them unreadable, and so would removing the key's grant to Cloud Storage. Changing the bucket's default key is also off limits. On the Terraform side, grants are never targeted with `terraform apply -replace=...` or `terraform taint`, and `customer-bucket-setup-gcs.tf` keeps its `prevent_destroy`.